**Adding more breakpoints won't recover these cache hits**

To stop misses in a thinking conversation, a developer might mark both the `tool_result` and the newest user text as cache breakpoints. On a model that strips earlier thinking, the miss still happens. Both markers sit after a thinking block that disappears when a user message other than a tool result is sent, and messages miss from the first block removed. Claude Haiku 4.5 strips by default in the Claude API, along with Claude Sonnet 4.5, Claude Opus 4.1, Claude Opus 4 and Claude Sonnet 4 where still served. Thinking block clearing can change that default.